**`permissions.disableBypassPermissionsMode` in VS Code**

`permissions.disableBypassPermissionsMode` is a Claude Code setting that the VS Code permission mode picker began to respect in version 2.1.69. The picker takes the value from the effective Claude Code settings, including managed/policy settings. When the value is `disable`, bypass permissions mode is hidden from the picker.